**List Compliance Roles (Claude Compliance API)**

List Compliance Roles is an endpoint of the Claude Compliance API that returns the roles of one organization. It is called with the HTTP method `GET` at this path:

```
GET /v1/compliance/organizations/{org_uuid}/roles
```

The `{org_uuid}` placeholder is replaced with the organization's UUID. The roles come back as objects in an array named `data`, and each one carries an identifier, a name, a description and two timestamps.